**When does an agent's effort level survive an update in Claude Managed Agents, and when is it lost? I don't want to restate it needlessly.**

It depends on the model `id`. Suppose the agent stores `{"id": "claude-opus-5-6", "effort": "high"}` and you call `POST /v1/agents/{id}` with a `model` object lacking `effort`:

```json
{"model": {"id": "claude-opus-5-6", "inference_geo": "global"}}
```

The `id` is unchanged, so effort stays `high`. If the update names a different `id`, an omitted `effort` resets to the new model's default, so restate it when switching models. `effort` is the only field inside `model` treated this way; the others, such as `inference_geo`, are replaced along with the object.